After deploying the Helm chart for a Claude Enterprise MCP tunnel, an infrastructure engineer at a hotel group wants front-desk staff to see the room-booking tools in claude.ai. She handles the cluster, and she needs to know who finishes the job on the claude.ai side.

That step belongs to an Owner, which means someone with the Owner or Primary Owner role in the organization. The Owner creates the custom connector, the entry that makes one MCP server available in claude.ai.

Her part is to hand over what the Owner will enter. The message needs the connector URL, the authentication settings that the Owner should pick, and the OAuth client ID if there is one. The URL combines the route name, the tunnel domain and the server's path, in the form `https://docs.abc123.tunnel.anthropic.com/mcp`.